A vendor of property-inspection software sells to customers who reach Claude in different ways, and its support form gives everyone the same advice for login failures: "make a new key." That advice only fits some of them.

A 401 `authentication_error` points to a credential problem, and the credential in question depends on the platform:

- **Claude API:** the API key may be malformed, revoked or expired.
- **Claude Platform on AWS:** the 401 can also indicate trouble with the AWS credentials or with the SigV4 signature on the request.
- **Claude Models on Google Cloud (Anthropic managed):** the Google Cloud credentials can be the cause.

The form should ask which platform the customer uses before suggesting a fix. One 401 is unrelated to credentials: a message starting `CORS requests are not allowed for this Organization` means a setting blocks requests sent directly from a browser.